Claude Fable 5.2 comes with a data retention requirement of 30 days. It isn't offered under a legacy zero data retention (Legacy ZDR) arrangement unless Anthropic expressly authorizes it. An organization or workspace running Claude Opus 5.5 under Legacy ZDR has two routes before switching: turn on 30-day retention for a workspace, or contact its Anthropic account team. Without that step, each request to Claude Fable 5.2 on the Claude API returns a 400 `invalid_request_error`.